Six lines is one threshold at which Anthropic's code-review plugin stops offering a committable suggestion block. Fixes of 6+ lines, structural changes and changes across multiple locations are explained in words, covering the issue and the suggested fix. Small, self-contained fixes may carry a suggestion under a strict condition: "Never post a committable suggestion UNLESS committing the suggestion fixes the issue entirely." A fix needing follow-up steps therefore gets none. These rules govern the inline comments posted by `/code-review` in anthropics/claude-plugins-official.